**The prompt argument of `/autofix-pr`**

In Claude Code, `/autofix-pr [prompt]` spawns a cloud session that watches the current branch's pull request and pushes fixes, and it needs the `gh` CLI plus access to cloud sessions. Run without a prompt, it tells the cloud session to fix every CI failure and every review comment. Adding a prompt gives the session different instructions, as in this example:

```
/autofix-pr only fix lint and type errors
```